**I've avoided Claude Code because I assume setup eats an afternoon. Is it really worth the hassle?**

Setup is much shorter than that. If you already have Claude Desktop, there is nothing to install: sign in and open the "Code" tab. If you want Claude Code in your terminal, the install takes roughly two minutes. After that, a single run of this command is sufficient to begin working:

```
/init
```

The `/init` command generates a `CLAUDE.md` file from your repository, so Claude stops re-asking about your conventions. The Claude Code Quickstart is the place to look if you want more depth on getting started.